The Claude Tag API shares a word with Claude Enterprise project tags (beta) but does a different job: it changes Claude's settings in Slack, and those settings aren't related to project tags. The Spend Limits API is another neighbor to keep separate, since it sets a spend limit on each member. Project tags do neither task. They are labels on claude.ai projects that let reports group usage and cost by code.